**Q: My understanding is that two urgent problems at the same moment normally mean two separate pages in the On-Call Kit, and that they merge only when they share a cause. Is that so?**

Yes. Under the `ONCALL.md` policy in Anthropic's On-Call Kit, two page-severity findings at once (findings serious enough to page a human) produce two pages and two entries in `paging-log.md`.

The exception depends on correlation. If correlation says the two findings have one cause, a single page goes out, and it names both symptoms. The policy points to triage step 3b for that case. Without a correlation showing one cause, the default of two pages and two log entries stands.